**Q: I want a script to record every command that Claude Code's auto mode denies, so I can tune our config. Which hook do I use? I was planning to match `reason` against the "Auto mode:" string from the on-screen notice.**

Add a `PermissionDenied` hook. It receives the exact input of a call denied by auto mode's classifier as `tool_input`, so that's the field to record.

Matching on the notice's prefix won't work. On-screen notices read like `bash blocked by auto mode · /permissions · Auto mode: [Data Exfiltration]`, but the hook's `reason` has no `Auto mode:` prefix. Expect text such as `Blocked by classifier` there instead of `No reason provided`.